The `Host` and `Origin` check is a two-line guard for the local HTTP handler of a Claude Code channel, an MCP server that pushes events into a session. In TypeScript it returns status 403 unless the `Host` header is local and no `Origin` header is present:

```ts
const local = /^(localhost|127\.0\.0\.1)(:\d+)?$/i.test(req.headers.get('host') ?? '')
if (!local || req.headers.has('origin')) return new Response('forbidden', { status: 403 })
```

It blocks browser-based requests because browsers add `Origin` to a POST or a cross-site read, and DNS rebinding leaves a `Host` that isn't local. Channels are in research preview; Team and Enterprise organizations must explicitly enable them.